Handing off a task does not mean losing touch with it. A developer sends "clean up this dataset" as a user event, and Claude starts running tools by itself while results stream back over server-sent events (SSE). If a detail was missed, another user event guides the agent as it works. If the approach is wrong, interrupting the agent allows a change of direction. This send, stream, steer and interrupt pattern describes a session in Claude Managed Agents, Anthropic's beta agent harness.